**Why some subagent worktrees vanish and others remain**

After Claude Code subagents complete, one worktree may disappear immediately while another stays on disk. The difference is what git reports. No new commits plus a clean `git status` allows Claude Code to delete the worktree at once. New commits, modified files or untracked files keep it around until it becomes eligible for the periodic cleanup sweep. This git check on subagent completion isn't used for worktrees that a `WorktreeCreate` hook made; for those, consult the WorktreeRemove documentation.